**An expiry date is approaching on a tunnel's server certificate**

Renewing it ahead of that date is up to your organization, which handles the server certificate's management for an MCP tunnel on Claude Platform (research preview; MCP is the Model Context Protocol). Anthropic's certificate task is a different one: checking your CA certificate for validity before it connects to the proxy that you run. This division comes from the shared responsibility model for MCP tunnels.